The complex research prompt that Anthropic offers as a sample sets a working method for Claude's latest models, such as Claude 4.6 and later. It helps Claude move through large corpora methodically and critique its findings iteratively.

```text
Search for this information in a structured way. As you gather data, develop several
competing hypotheses. Track your confidence levels in your progress notes to improve
calibration. Regularly self-critique your approach and plan. Update a hypothesis tree or
research notes file to persist information and provide transparency. Break down this
complex research task systematically.
```

Confidence tracking serves calibration, while the hypothesis tree or notes file preserves information and makes the work transparent.